The product manager at a small software company wants customers to see ThoughtSpot content inside the company's own web app, and Kenji, the front-end developer, has to build it. He has never done this with ThoughtSpot and would like Claude to have relevant guidance on hand.

The ThoughtSpot Spottercode plugin, found in the Claude marketplace, includes a component for exactly this task: get-visual-embed-sdk-reference. It gives guidance for embedding ThoughtSpot content in web applications using the Visual Embed SDK, the software development kit used for that embedding. Of the plugin's three guidance components, it is the one described as covering web embedding; get-rest-api-reference addresses the REST API v2, and get-developer-docs-reference addresses searching general developer documentation.

Kenji gets it by choosing "Add to Claude" on the ThoughtSpot Spottercode listing.